**Q: I've been poking through the claude-code-setup plugin, and our app already reports errors to Sentry. In what situations would its recommender actually suggest hooking Sentry up to Claude?**

The plugin's claude-automation-recommender skill lists Sentry MCP, a Model Context Protocol server that connects Claude to Sentry, as best for error tracking and debugging. Its reference file, `mcp-servers.md`, names four situations for recommending it. The first is that Sentry is already configured, which shows up as `@sentry/*` packages in the dependencies. The second is production debugging, where errors need investigating. Error patterns are the third, with grouping similar issues as the example. The last is release tracking, which means correlating deploys with errors. An app with `@sentry/*` in its dependencies fits the first case directly.